After submitting many Messages requests at once with the beta `POST /v1/messages/batches` call in the Claude API, a developer gets back a description of the batch. It gives an identifier (`id`), progress (`processing_status`, `request_counts`), a results link set only once processing ends (`results_url`), and times for creation, expiry, ending, cancellation and archiving (`created_at`, `expires_at`, `ended_at`, `cancel_initiated_at`, `archived_at`). Its `type` field always reads `"message_batch"`. This response object is named `BetaMessageBatch`.